A person working in the Claude Code terminal may see a request for input appear on its own, because a Model Context Protocol (MCP) server has paused a call and sent it. Instructions on how to answer are covered in the elicitation request docs, as Anthropic notes in the Claude changelog. Such a prompt, which takes the shape of a form or a link, is an MCP elicitation request.